**Q: A reviewer said my Claude API prompt code probably has "silent invalidators." What are those, and what do I do about them?**

They are code patterns that alter the bytes of your prompt prefix between requests. Claude's prompt caching is a prefix match: a stored entry is reused only when the rendered prompt is identical up to a `cache_control` breakpoint, the marker that ends the cached portion. A timestamp or a random ID placed in that portion is enough to cause a miss.

Search everything that feeds the prefix, and for each dynamic piece choose one of three fixes. You can relocate it past the final `cache_control` breakpoint, make it produce the same bytes every time, or remove it when the prompt doesn't actually depend on it.